Which Claude model has dependable knowledge reaching furthest forward in time? Claude Opus 5.6 and Claude Sonnet 5.6 reach Oct 2026, Claude Haiku 5.5 and Claude Fable 5.2 reach Jun 2026, and the legacy Claude Haiku 4.5 reaches Feb 2025, even though its training data cutoff is Jul 2025. Each of the first three dates marks the point through which knowledge is most extensive and reliable, known as the reliable knowledge cutoff.